**Two checks on the blocks before sending a continuation**

Before a `user` message asks Claude to continue without a resumption token, scan the unfinished turn twice. One check finds server or MCP tool calls that lack a result and weren't skipped. The other finds connector text that isn't followed by a tool call or a `fallback` block. Everything found is removed before the request is sent. In Resumable Messages (Claude Platform, beta), the block types involved are `server_tool_use` and `mcp_tool_use` for the first check and `connector_text` for the second.